A parking-management vendor built a screen-operating agent against the Claude API using Claude Sonnet 5. A large customer now wants it run through Google Cloud, and the team fears maintaining a second set of tool definitions.

A second set is unnecessary. The computer use toolset (`computer_toolset_20260801`) and the browser use toolset (`browser_toolset_20260801`) became available on the Claude API on August 19, 2026, and on Google Cloud on August 20, 2026. Requests on Google Cloud used the same `tools` entries as on the Claude API, so the vendor's definitions carry over.

Both releases listed the same five models:

- Claude Fable 5
- Claude Mythos 5
- Claude Opus 5
- Claude Sonnet 5
- Claude Opus 4.8

Claude Sonnet 5 is among them, so the agent can keep its model as well as its tool entries.